**Example secrets file with both Google Cloud token entries**

The secrets file of Claude Code's self-hosted Agent Proxy can hold one Google Cloud token entry of each kind, as this YAML does:

```yaml
gcp-access:
  identity: gcp_access_token
  allowed_hosts: [storage.googleapis.com, bigquery.googleapis.com]
  scopes: [https://www.googleapis.com/auth/cloud-platform]
gcp-id:
  identity: gcp_id_token
  allowed_hosts: [example.com]
```

The `gcp-access` entry adds an access token to requests to two Google API hosts and lists one scope. The `gcp-id` entry adds an ID token to requests to `example.com`. The proxy creates both tokens as its own Google Cloud identity.